**Question:** I'm writing stream-handling code for the Anthropic C# SDK. Can I assume each content block opens empty and then fills in through delta events?

**Answer:** You can't. The SDK's contributor guide (CLAUDE.md in anthropics/anthropic-sdk-csharp) notes that not every block has deltas. Some arrive complete in the `content_block_start` event: `redacted_thinking` blocks, and the results of server tools and MCP tools. New block types keep appearing too, so the default should be to pass whole blocks through.

The reverse assumption also fails. Some fields arrive only as deltas and are not on the start block. A thinking block's `signature` is the guide's example.